**Carbone Skill: what Claude can produce with it**

The Carbone Skill is the Claude marketplace plugin that serves as the official reference for the Carbone declarative templating language. Its listing says that, once the skill is installed, Claude can do two kinds of work: design Carbone templates from scratch, or embed correct Carbone tags into generated documents. The listing applies this across all supported output formats, which it gives as DOCX, XLSX, PPTX, ODT, ODS, HTML, Markdown and PDF.